**Two fallback models, and the first one errors**

Picture a streamed Claude request that is refused, with two models listed as fallbacks. The request to the first model fails. That entry is passed over, the refusal's credit token (from the `fallback-credit-2026-07-01` beta) moves on, and the second model gets its turn. Should the second request fail too, what arrives in your code is the refusal. This is the streaming behavior of the client-side refusal fallback middleware, a beta feature in the Claude SDKs.